**`skippedLinks` on `RewindFilesResult`**

`skippedLinks` is an optional number on `RewindFilesResult`, the type that the TypeScript Agent SDK uses for the result of a `rewindFiles()` operation. It counts the tracked paths that the rewind skipped for link safety, with symlinks as one example. The field requires Claude Code v2.1.216 or later. Because the SDK version tracks the bundled Claude Code version by patch number, that corresponds to Agent SDK v0.3.216 or later.

```typescript
function skippedCount(result: RewindFilesResult) {
  return result.skippedLinks; // number or undefined
}
```